**Does letting the Claude API handle prompt caching for me take a separate setting, or do I still tag content blocks?**

You don't tag a block. Automatic prompt caching is one `cache_control` field placed at the top level of the request, beside `system` and `messages`:

```json
"cache_control": {"type": "ephemeral"}
```

A breakpoint marks the point up to which the prompt is cached, and with this field the API positions it for you. The entry's TTL (its lifetime) is 5 minutes unless you add `ttl: "1h"` to the same field. Remember to count it against your limit: each request has 4 breakpoint slots, and the automatic breakpoint occupies one, which leaves three for markers you place yourself. Some models and platforms lack automatic caching and reject the top-level field.